Networks with restrictive outbound rules are a frequent setting for a tunnel that won't connect. If an MCP tunnel on Claude Platform, currently in research preview, fails this way, open the cloudflared logs first, since cloudflared makes the outbound connection to the tunnel edge. Next, review whether a firewall sits in that path and blocks the traffic. The rule to look for concerns outbound TCP/UDP on port 7844.